**Q: I assumed Remote Control moved my Claude Code session to the cloud, but it went offline when I closed my terminal. Why?**

Nothing moves to the cloud. Remote Control runs as a local process, and the web and mobile interfaces are a window into it. Closing the terminal, quitting the Desktop app or VS Code that runs the session, or stopping the `claude` process in any other way takes the session offline until you bring it back.

The same rule matters on a remote machine. If you SSH in and run `claude` from a terminal there, start it inside `tmux` or `screen` so the session keeps running after you disconnect from SSH:

```bash
tmux
claude
```